An equity analyst who wants Claude to draft an initiating coverage report has a dedicated command in Anthropic's Claude for Financial Services repository, anthropics/financial-services on GitHub. The command carries the description "Create an initiating coverage report" and ships with the repository's equity-research vertical plugin, the bundle of skills, slash commands and data connectors for that field. It is named `initiate`, and the file that defines it is `plugins/vertical-plugins/equity-research/commands/initiate.md`. As with other analyst work product from the repository, the result is staged for human sign-off.